The engineering team at a regional water utility is designing an agent that investigates disputed meter readings. They already work with several cloud providers and ask which of them can host Claude Managed Agents.

Claude Managed Agents is not available on partner-operated cloud platforms, with a single exception: Amazon Bedrock. On Bedrock, AWS bills the sessions, and Anthropic's listed Managed Agents rates do not apply. A Bedrock estimate should not be built on figures such as $0.08 USD per session-hour of runtime.

Claude Platform on AWS is a different case from Bedrock. There, session token and runtime charges convert to Claude Consumption Units at the standard rate. Claude Models on Google Cloud (Anthropic managed) also bills usage in Claude Consumption Units. The team needs to name the exact offering before pricing the project.